**Why a weaker model cannot guide the agent**

Strategic guidance in a Claude Managed Agents session has to come from a model no less capable than the agent's own. Once such a model is configured, the primary thread of the session can turn to it in the middle of a turn. The configuration is an entry in the multiagent roster, naming the `model` and typed as follows:

```json
{"type": "advisor"}
```

This role, added on August 7, 2026, is the advisor.